Script-ending errors are a group of failures in Claude Managed Agents (beta) sessions with async tools that make the server end a thread's scripts and close their calls. They aren't stops, after most of which scripts stay open. The group includes errors such as a `session.error` event that ends the turn because of an Anthropic safety check, an `exhausted` error (a `session.error` whose `retry_status` has the type `exhausted`) raised because the thread isn't allowed to run or to use its model, and, on a subagent's thread, an `exhausted` error raised because the Messages API can't accept an image, a document, a URL, or a file.